**Q: What request settings does the `situate_context` method on the cookbook's `ContextualVectorDB` use, and what does it hand back? I need the usage numbers too.**

In the Claude Cookbook tutorial "Enhancing RAG with Contextual Retrieval", dated September 13, 2024, that Python method asks Claude for a chunk's context as follows:

```python
response = self.anthropic_client.messages.create(
    model=MODEL_NAME,
    max_tokens=1000,
    temperature=0.0,
    messages=messages,  # one user message: cached document block, then chunk block
    extra_headers={"anthropic-beta": "prompt-caching-2024-07-31"},
)
return response.content[0].text, response.usage
```

It returns a pair: the generated context text and the `usage` object, which the class adds to its token counters. The `prompt-caching-2024-07-31` beta header is what this method sent as of that September 2024 tutorial. The tutorial's standalone `situate_context` function differs: it uses `max_tokens=1024`, sends no beta header and returns the whole response.